**How do I point Claude Desktop at a Salesforce sandbox rather than production? Is swapping the login URL enough?**

It takes three things. First, do the org preparation inside the sandbox: register Claude Desktop as an agent in the Headless Toolkit App, copy that agent's Consumer Key, and activate the **Salesforce** MCP server. A sandbox doesn't need the usage-based billing that Salesforce requires for production.

Second, in the `salesforce` MCP server entry, enter the sandbox's login URL as the authorization server, for example `["https://test.salesforce.com"]`.

Third, set the entry's URL to the sandbox endpoint:

```
https://api.salesforce.com/platform/mcp/v1/sandbox/platform/headless
```

It differs from the standard URL by the `sandbox` segment after `v1`.